**A teammate says we never need to edit our model setting again, because `claude-sonnet-4-6` always hands requests to whichever Sonnet performs best right now. True?**

Your teammate has picked up a common misconception. On the Claude API, `claude-sonnet-4-6` reaches one fixed snapshot of Claude Sonnet 4.6, and every request that sends this string gets that same snapshot. Beginning with the Claude 4.6 generation, the ID without a date is the canonical model ID of the release, not a routing label that follows the newest or strongest version. Claude Sonnet 5, for example, has an ID of its own, `claude-sonnet-5`, and requests for `claude-sonnet-4-6` are not redirected to it. If the team wants a newer Sonnet, somebody has to change the setting to the newer ID.